`index` on a content block in a Claude Messages API stream corresponds to that block's index in the `content` array of the final Message. Every block is delivered by a `content_block_start` event, any number of `content_block_delta` events, and a `content_block_stop` event. A block streamed with an `index` of 1 therefore sits at index 1 of the finished `content` array.